Swallowing every API failure would hide problems that a replay or an unthreaded request can't fix. Python code that sends `thread` itself (message threads, a Claude Messages API beta for short-term server-side conversations) therefore handles a fixed list and re-raises the rest. While opening a thread, only `thread_unsupported_request` is handled. While continuing one, three more codes are:

```python
if code == "thread_unsupported_request" or (code == "thread_not_found" and replayed):
    threaded = False
elif code not in ("thread_not_found", "thread_already_continued", "thread_continue_in_flight"):
    raise
```

`replayed` means the last reply came from a full resend, and `code` is read from the caught `anthropic.APIStatusError`.